**There's one command Claude Code must never run in our repo. Is a firm "never do this" line in CLAUDE.md enough?**

No. Anthropic's June 18, 2026 article "Steering Claude Code" called an instruction the wrong tool for something that absolutely must not happen. It said Claude will follow such a rule most of the time but can fail under pressure, in a long session, in an ambiguous situation, or because of a prompt injection in a file it accesses during the task. A real guardrail has to be deterministic, and the enforcement methods are hooks and permissions. For example, a `PreToolUse` hook can inspect the call and exit with code 2 to block it.